Fable and Mythos support in the Claude Files API covers seven models. The Fable models are `claude-fable-5-2`, `claude-fable-5-1` and `claude-fable-5`. The Mythos models are `claude-mythos-5-2`, `claude-mythos-5-1`, `claude-mythos-5` and `claude-mythos-preview`. The Files API stores an uploaded file and lets Messages requests reference it by `file_id`, which works on models that support the type of file being referenced.